# Reading a subagent's final response from a hook

When a Claude Code subagent finishes responding, a hook can read what it said last in `last_assistant_message`. The same input identifies the subagent through `agent_id` and `agent_type`, locates its transcript through `agent_transcript_path`, and includes `stop_hook_active`. The event that supplies these fields is `SubagentStop`. Two cautions apply. With the `SubagentHandback` tool on v2.1.271 or later, the last message isn't the delivered report. For the built-in `web-fetch` subagent, only hooks from managed settings run on this event.